**VPC Service Controls perimeter requirements for EFS storage**

A VPC Service Controls perimeter needs a specific ingress rule when customer-owned storage for Enterprise Frontier Safeguards (EFS, in beta) uses a Google Cloud bucket. The rule admits Anthropic's accounts to `storage.googleapis.com`, and it has to accept them from any source. Two other controls carry a simpler requirement: IP filtering and IAM deny policies must not reach Anthropic's accounts. Review all three along with your other organization policies before creating the bucket.